"Why does my streamed status line wait before the next note shows up?" If the wait lasts several seconds, the answer is that streaming normally behaves this way. Claude Fable 5.2 and the other supported models write brief notes ahead of tool calls, and a gap of that size before one appears in the stream is ordinary. The notes in question are progress updates, enabled in beta on the Messages API by the `"updates"` value of `thinking.display`.